**Beginner question: what is a "beta header" on Claude Platform for? I ran into `fast-mode-2026-02-01` and don't know what it does.**

A beta header gives you access to experimental features and new model capabilities before they become part of the standard API.

`fast-mode-2026-02-01` is the one tied to fast mode, the premium-priced option that produces up to 2.5x higher output tokens per second. It is required in Messages API requests to Claude Opus 5, where fast mode is a research preview on the Claude API and access goes through your account manager. The request also needs `speed: "fast"`.

Claude Fable 5.2, Claude Mythos 5.2, Claude Opus 5.6 and Claude Opus 5.5 support fast mode on their respective platforms and are not listed as needing this header.